Some custom tools take long enough that their output is not ready when a Claude API application replies to Claude's tool calls. The application can report such a call as still in progress: its `tool_result` block in the next user message carries `status: "running"`, and the actual output follows in later messages. This option belongs to async tools, a feature that is optional and intended for slow custom tools.